The founder of a surf-forecast app has promised a demo in which Claude queries the tide-data MCP server running in his Kubernetes cluster. He assumes he can switch the connection on whenever he likes.

MCP tunnels on Claude Platform fit this job: the Anthropic Helm chart installs the tunnel stack on the cluster, and Claude reaches each configured server at a name under the tunnel domain. The feature is in research preview, however, so trying it starts with a request. He submits that request at https://claude.com/form/mcp-tunnels before planning the installation.

His cofounder forwards material about MCP tunnels in Claude Enterprise. That product has its own separate documentation. The research-preview request and the Helm steps he is following belong to MCP tunnels on Claude Platform.